A quality manager who keeps the design record expects every decision memo in the plant's own layout. During setup, though, nobody supplied the blank form, and she wants to know what shape the memo will arrive in.

The trade-study-report skill in Anthropic's Claude for Manufacturing plugin uses the plant's memo template where the onboarding skill captured one. Without it, the skill tells Claude to fall back to prior trade studies for format, failing that to a neutral memo structure, and to say which was used. It does this because onboarding's gaps list, its record of what is still missing, promises exactly this degradation. If prior trade studies are also unavailable, the memo uses a neutral structure and says the plant's own format was not available. Naming the format keeps anyone from mistaking it for the plant's own.